`get_weather`, forced on Claude Sonnet 5 with `tool_choice={"type": "tool", "name": "get_weather"}`, is requested in the user message on Claude Sonnet 5.6. The Python SDK call switches to `auto` and turns on strict tool use:

```python
client.messages.create(
    model="claude-sonnet-5-6",
    max_tokens=1024,
    tools=[{**tool, "strict": True} for tool in tools],
    tool_choice={"type": "auto"},
    messages=[
        {
            "role": "user",
            "content": "What's the weather in Paris? Use the get_weather tool.",
        }
    ],
)
```

This example is minimal. In a real request, set an effort level, leave room for thinking, and apply `strict` only to the tools that need it.